While exporting agent conversations to PDF, a chemistry homework helper finds one reply containing a nearly empty object. The developer suspects a truncated download and starts searching for the missing text.

Nothing was lost in transit. In Claude Managed Agents (beta), message content in agent events can include this block:

```json
{"type": "redacted"}
```

It is a placeholder for content withheld by Anthropic model policy. The block carries no other fields, so it holds no text or reason for the exporter to extract. A sensible exporter checks each block's `type` and prints a short notice, such as "content withheld", where the placeholder sits.

Redacted blocks appear only in content that the platform emits. They cannot travel the other way: a user event that includes one is rejected by the API with a 400 error.